**There are a dozen security knobs in Claude Managed Agents and I have one afternoon. Which ones come first?**

Work in the order Anthropic ranks them, most important first:

1. Where the agent runs (cloud or self-hosted sandbox)
2. Limits on the environment's network
3. Credentials kept in vaults
4. Restrictions on web search and web fetch
5. Approval of risky actions
6. The smallest tool set the agent can work with

The remaining recommendations cover untrusted input, budgets, an IP allowlist, offline transcript review, and monitoring. All of these settings in Claude Managed Agents (beta) serve one of two aims: narrowing what an agent can reach and do, or protecting the credentials you use for the Claude API.